Dictation in Claude for iOS or Android takes a few taps. Open the app and start a new chat with Claude. Tap the microphone icon, which sits on the right side of the chat input field, and then speak the prompt. When finished, tap the arrow icon to send it. A first-time user also needs to select a preferred language after tapping the microphone.